**Incident review: three faults in an agent's compaction rollout**

An engineering team added on-demand compaction (Claude API, beta `compact-2026-09-04`) to a tool-using agent. The feature returns a signed `compaction` block that summarizes earlier messages, and the application then sends that block in place of them. The first week exposed three faults.

**Fault 1: compaction fired in the middle of a tool call.** A token counter triggered compaction right after the assistant asked for a tool, and the code built the request from the live history. The API rejects a compaction request when its final assistant turn is still waiting for a tool result. The fix delays the trigger: the agent sends the tool results first and compacts afterward.

**Fault 2: a shared request builder added a budget field.** Every call from the agent included `output_config.task_budget.remaining`, and the compaction request came back as a 400. The team removed the field from that one call, and the next ordinary turn then failed with a 400 as well. The restriction has two parts: the field is refused on the compaction request, and it is refused on each request that carries the `compaction` block. The builder now omits it from both kinds of request.

**Fault 3: the beta header was attached to one call only.** A reviewer noticed that only the function that requested the summary set `compact-2026-09-04`. The header is required there and also on all later requests whose `messages` include the block, so it was moved into the shared builder.

Faults 2 and 3 are now handled by one test in the builder, which asks whether a request either has the `compaction` field or contains a `compaction` block. When it does, the header is added and `output_config.task_budget.remaining` is left out.